**`system.message` in `initial_events`: allowed or not? Claude Managed Agents, CreateSession.**

Not allowed. The `initial_events` field, which sends events at session creation and starts the agent loop, accepts exactly two event types in the Managed Agents beta: `user.message` and `user.define_outcome`. It takes no `system.message` and none of the tool-result kinds, such as `user.custom_tool_result`. Because validation is all-or-nothing, one disallowed entry fails the whole list.

A valid list that uses both permitted types looks like this:

```json
[
  { "type": "user.message", "content": [{ "type": "text", "text": "Review the auth module." }] },
  {
    "type": "user.define_outcome",
    "description": "Build a DCF model for Costco in .xlsx",
    "rubric": { "type": "file", "file_id": "file_01..." }
  }
]
```